Opening a session as the very first API call does not work in Claude Managed Agents, because a session points to an agent by ID and that agent must already exist. The `model`, `system` and `tools` values are defined on the agent object. One session can substitute its own values for them, with effect limited to that session. Since the agent ID is needed up front, the request that begins every flow is `POST /v1/agents`.